**Decision guide: which Anthropic-provided tool does your Claude API agent need?**

Start from what Claude has to do, then check who executes the resulting calls. "Client-side" means that your harness (the code that handles Claude's tool calls) does the work. "Server-side" means that Anthropic does.

*Does Claude need to read or change files?* Choose the text editor tool. It is client-side: Claude views, creates and edits files through your implementation, and Anthropic offers a reference implementation.

*Does Claude need to run code, and would you rather not manage a sandbox?* Choose the code execution tool. It is server-side, an Anthropic-hosted container that comes with built-in file and bash sub-tools. Nothing executes on your side.

*Does the task depend on news, current events, recent docs or anything else past Claude's training cutoff, or on the content of one particular URL?* Choose web search or web fetch. Both are server-side. Claude issues the query or the URL, Anthropic executes it, and the results come back with citations.

*Must Claude carry context from one session into the next?* Choose the memory tool. Claude reads and writes a `/memories` directory. Because the tool is client-side, the storage backend behind that directory is yours to implement.

*Is the target a visual interface, such as a GUI or a web app?* Choose computer use, with which Claude captures screenshots and sends mouse and keyboard commands. This tool leaves the hosting decision open: run the environment yourself, or let Anthropic host it.